Cox Communications is a family-owned telecommunications company and the third-largest cable provider in the United States. It serves six million customers over a fiber-powered network that reaches roughly 12 million homes and businesses. Anthropic published a customer Q&A about Cox on June 25, 2026, which describes it as the largest privately-held telecom company in the US. The Q&A names Accenture and AWS as the partners.